# Briefing: How the deploy-checklist Skill Handles Rollback

**Subject.** This briefing covers rollback planning in `/deploy-checklist`, a skill in the Engineering plugin of Anthropic's knowledge-work-plugins GitHub repository. A rollback trigger is a condition that, once met, signals that a deploy should be reverted.

**When to decide.** The skill's advice on timing is: "Decide when to roll back before you deploy, not during." It pairs this with two other tips. One is to run the checklist ahead of every deploy, even a routine one, since a checklist guards against forgotten steps. The other is to customize it a single time for your stack and reuse it afterward.

**What to decide.** The template's Rollback Triggers section asks for three values: the percentage above which the error rate is too high, the number of milliseconds above which P50 (median) latency is too high, and the critical user flow whose failure counts as a trigger. All three appear as placeholders.

**Where thresholds can come from.** If a monitoring tool is connected, the skill instructs Claude to pre-fill the thresholds using current baselines. Under the same condition, it also tells Claude to set up a metric watch for the period after the deploy.

**When the signals are observed.** The Deploy section starts with deploying to staging and verifying there, then running smoke tests, then deploying to production, by canary if that option is available. Its final two steps are monitoring error rates and latency for 15 minutes and verifying key user flows, which cover the same three kinds of signal that the triggers name.